**I thought hill-climbing was only for raising quality on a model you're staying with. Does it apply when switching to a newer Claude model?**

It does. A model migration, where an app moves to a newer Claude model and its prompts get tuned for that model, is a supported reason to use `/claude-api hillclimb`. The loop stays the same: run a fixed eval, read the failures, change something, run again. The extra requirement concerns what you propose each round. Every change has to account for the new model's breaking changes and its behavioral shifts, so learn those for your target model before drafting edits. The usual prerequisites hold as well: a runnable eval script and proof that its numbers are trustworthy.